`ANTHROPIC_API_KEY` and `KIT_MODEL` are the two variables exported for live runs of the support-desk example in anthropics/single-agent-loop-kit:

```bash
export ANTHROPIC_API_KEY=<your key>
export KIT_MODEL=<the Claude model id you use>
```

The first gives the Anthropic SDK a credential, and any credential the SDK can find works in place of the key. The second picks the Claude model. The runbook then has the user start Claude Code with `claude` in that same terminal, which lets the eval runs it launches see the virtual environment and both variables.